A product manager at a mid-sized software firm is writing a history of her team's tooling choices and wants to know when Anthropic's second-generation model first became usable through Amazon's cloud, and who was building with it early on. The date she needs is August 23, 2023. On that day Anthropic announced that Claude 2 was available to customers on Amazon Bedrock, the fully managed service that offers foundation models through an API. The announcement named three example teams building with the newly available model: LexisNexis Legal & Professional, Lonely Planet and Ricoh USA. For her timeline, she can record the date, the model (Claude 2), the platform (Amazon Bedrock) and those three companies as the examples Anthropic chose.